Parallel tool use is the name for a Claude response that calls several tools at once. A Messages API request can opt out by adding `"disable_parallel_tool_use": True` to its `tool_choice`, which asks Claude for at most one tool call in each turn. The flag sits inside `tool_choice`, next to `type`, as in this Python request:

```python
response = client.messages.create(
    model="claude-opus-5-6",
    max_tokens=1024,
    tools=tools,
    tool_choice={"type": "auto", "disable_parallel_tool_use": True},
    messages=messages,
)
```